**Order of blocks in the refusal `user` message**

The refusal `user` message tells Claude Opus 5.6 that a safety classifier stopped its previous response. Its content has an order: it opens with one error `tool_result` block for every tool call that didn't run, and the note about the refusal comes after those blocks. A different placement applies when the application kept nothing of the stopped response. In that case, append the note as a `text` block to the end of the last `user` message.